An idea held in a business owner's head has to be put into terms an AI model can act on. That translation happens through prompts that are well structured, specific and clear, and that spell out what a good result looks like. In the Claude Academy course AI Fluency for Small Businesses, conveying a vision to the model in this way is the skill called Description.